Something broke quietly in a public library's book-recommendation kiosk. Its Anthropic Python client was set to record content in traces through a chosen tracer provider, yet calls labelled with a visitor's chat lost those settings.

The cause is how `with_options(open_telemetry=...)` works in the Anthropic Python SDK. It does not merge with the client's existing OpenTelemetry settings. The value passed becomes the complete option on the client copy that is returned, so a dict holding only `conversation_id` leaves out `tracer_provider` and `traces`.

```python
client = Anthropic(
    open_telemetry={"tracer_provider": provider, "traces": {"content_mode": "content"}}
)

# Replaces everything with just the ID
bare = client.with_options(open_telemetry={"conversation_id": "conv_42"})

# Keeps the provider and content mode, adds the ID
full = client.with_options(
    open_telemetry={**client.open_telemetry, "conversation_id": "conv_42"}
)
```

The fix for the kiosk is the second form: build the new value from `client.open_telemetry`, then add or override the key that should differ.